Seeing `secret/tunnel-connect created` in the terminal means that the connect token for a Claude Enterprise MCP tunnel is now stored in Kubernetes. These bash or zsh commands produce that line by making a namespace just for the tunnel and asking you to paste the token:

```bash
kubectl create namespace mcp-tunnel
(
  printf 'Connect token: '; read -rs TOKEN; echo
  [ -n "$TOKEN" ] && printf %s "$TOKEN" |
    kubectl -n mcp-tunnel create secret generic tunnel-connect \
      --from-file=connect-token=/dev/stdin
)
```

Handle the value carefully, since a tunnel client holding it can receive any of the tunnel's requests. Swap `mcp-tunnel` for your install's name if you chose another. The resulting Secret is `tunnel-connect`.